Ai-jen Poo, Co-founder and President of the National Domestic Workers Alliance (NDWA), told Anthropic that invisibility defines the domestic workforce. A person could enter any neighborhood and not know which homes are also workplaces, she said: "There's no list, no registry." Nobody knows a worker is there except that worker and their boss. In her account, this invisibility also defines the challenge of organizing and improving working conditions, which is why technology has been such a powerful tool for NDWA.